**`state` came back `null` on a Security posture attestation whose time equals my stored `renewed` activity. How do I classify it?**

Read a `null` `state` as `in_force`. When the newest stored Compliance API activity is `attested`, `changed`, or `renewed` and its `created_at` equals `attested_at`, classify by `state`:

- `in_force` and the entry's `status` pairs with the activity's value (such as `attested_completed` with `completed`): Match, nothing to do.
- `in_force` and the `status` does not pair: Look into; contact Anthropic support, once.
- `review_due`, `check_passing`, or `setting_changed`: Expected. The attestation is not in effect, so act once on each new state without waiting for an activity. A return to `in_force` resets that.

Your case is therefore a Match or a Look into, depending on `status`.